Each client project at a web-design agency got its own address for Anthropic's alerts, and finished projects were simply switched off. Thirty-two entries later, with only nine active, the agency wants to add another.

An organization can have up to 32 organization webhook endpoints, a beta feature on the Claude API. Disabled endpoints still count toward that total, so switching one off frees no slot. Making room means deleting endpoints that are no longer needed, through the Admin API under `/v1/organizations/webhooks`.

Two fields help sort the list. `state` is `enabled` or `disabled`. `disabled_reason` says why Anthropic disabled the endpoint and is empty otherwise. A filled-in reason marks an endpoint that Anthropic turned off, which deserves a look before deletion, since it may belong to a live project. Anthropic disables an endpoint when, for example, its deliveries keep failing.